"[Retiring] Intuit QuickBooks", a connector listed in the Claude marketplace, remains usable until it retires. During that time users can still send invoices, estimates and payment links from Claude. They can also get reports, bills, customers, payroll and loan details. The connector leaves the directory on Dec 22, 2026 and stops working in January 2027.